**Curious reader of sample code:** I saw a tracing example where the Anthropic Java client is just `AnthropicOkHttpClient.fromEnv()`, with no tracer provider passed in. How does it get one?

**Answer:** Through global registration. The OpenTelemetry builder receives the provider with `.setTracerProvider(tracerProvider)` and is finished with `.buildAndRegisterGlobal()`. In that setup the Anthropic Java SDK client needs no tracing arguments of its own.

```java
OpenTelemetrySdk.builder()
    .setTracerProvider(tracerProvider)
    .setPropagators(ContextPropagators.create(W3CTraceContextPropagator.getInstance()))
    .buildAndRegisterGlobal();

var client = AnthropicOkHttpClient.fromEnv();
```

Order matters: the registration must happen before the first call that should be traced. The `.setPropagators(...)` line is there because an `OpenTelemetrySdk` built in code has no propagator registered.